**Decision guide: what goes in this cell, and how is it colored?**

This guide applies the rules of the 3-statement-model skill, from Anthropic's anthropics/financial-services repository, to a single cell of a financial model template. The colors are the skill's defaults, which yield to the template's own scheme or the user's instructions.

**Is it a historical actual, or an assumption driver in the Assumptions tab?** It is an input, and these are the only cells permitted to hold a hardcoded number. Use blue `#0000FF` font on light grey `#F2F2F2` or white fill.

**Is it a projection, roll-forward or subtotal?** It must be an Excel formula and never a pre-computed value. The skill treats this as non-negotiable. Ordinary formula cells take black font on white.

**Is it a link to another tab?** Linkages must be formulas too. Cross-tab links take green `#008000` font on white.

These choices follow one principle: font color says what a cell is (input, formula or link), and fill color says where you are (header, data or check).

**Is the output a standalone .xlsx file?** Use Python with openpyxl and write the formula as a string:

```python
ws["D15"] = "=D14*(1+Assumptions!$B$5)"
```

An assignment like `ws["D15"] = 12500` is the computed result the skill prohibits. Anyone about to calculate a value in Python and write the result to a cell is told to stop and write the formula instead. Run `recalc.py` before delivering the file. The same modeling principles hold identically when the work happens inside Excel through Office JS.